`strict: true` on a tool definition enables strict tool use, which makes the call match the tool's schema. On Claude Fable 5.2, where forced tool choice returns a 400 error, it is part of the replacement pattern: leave `tool_choice` at `auto`, name the tool in your instruction, and mark the tool strict. When the only reason for forcing a tool was schema-valid JSON, use JSON outputs. Neither feature is available for Claude Fable 5.2 in an organization with customer-managed encryption keys.